**Tool-based execution in Claude Code and Computer Use**

Claude Code and Computer Use share a trait called tool-based execution. Both use tools extensively, and both run those tools in loops, not as a single step. The loop continues until the agent reaches the success criteria for the task or hits an error. For Claude Code the tools do things like read files and run tests.